The MDM settings for the Claude Cowork EDR integration determine whether Claude runs the endpoint detection and response (EDR) vendor's sensor package when the local Cowork virtual machine (VM) starts. Removing them makes Claude stop running the package at later VM starts. It doesn't remove a sensor that is already installed. The integration is a beta for Team and Enterprise plans on Claude Desktop.